**gVisor in Claude Managed Agents sandboxes on Kubernetes**

gVisor is the boundary between the commands a model writes and the node's kernel in Claude Managed Agents self-hosted sandboxes on Kubernetes. The `cma-sandboxes` Helm chart can only request it, and the remaining node isolation is cluster configuration that the operator owns. Sandboxes get a node pool of their own, tainted so nothing else lands there, with the dispatcher and every other workload kept off it. gVisor and the node kernel must stay current, because a sandbox escape is a bug in one of them. When the cluster's IP ranges change, the operator revisits `egress.clusterCIDRs`.